Ten results or two: the search count on the bill is the same either way. Claude Platform records a single use for a single search, so the size of the result list never multiplies the search fee, though the results do count as input tokens. Failures are free of the fee. When the response body holds a `web_search_tool_result_error`, for example with `invalid_tool_input`, that search is not charged. These rules govern usage of the web search tool.